Consider an application that needs a screenshot from a tool on one Model Context Protocol (MCP) server and a chart from a tool on another. Claude's Messages API can connect to both servers in the same request, and images such as these can be received from MCP tools. Both abilities, several servers per request and images from tools, come with the beta MCP connector.